**Disabled** is the state that the Claude API gives a telemetry destination, an OTLP endpoint for OpenTelemetry spans, in two situations: the endpoint sends a `3xx` redirect, or all deliveries fail for 24 hours. While the destination is disabled, the API drops the spans for it. Enabling the destination again does not bring them back, because dropped spans aren't sent afterward.